Sofia, a cloud engineer, needs to see from her terminal what an insurance-claims agent did in one session. She has AWS credentials in her environment and the session's ID.

Listing events for Claude Managed Agents on Amazon Bedrock takes a request signed with AWS SigV4 for the `bedrock` service, plus the version header `anthropic-version: 2026-10-21` and the beta header `anthropic-beta: managed-agents-2026-04-01`. The session token goes in `x-amz-security-token`:

```bash
curl https://bedrock.$AWS_REGION.amazonaws.com/anthropic/v1/sessions/$SESSION_ID/events \
    -H 'anthropic-version: 2026-10-21' \
    -H 'anthropic-beta: managed-agents-2026-04-01' \
    --aws-sigv4 "aws:amz:$AWS_REGION:bedrock" \
    --user "$AWS_ACCESS_KEY_ID:$AWS_SECRET_ACCESS_KEY" \
    -H "x-amz-security-token: $AWS_SESSION_TOKEN"
```

A 200 response returns the session's events in a `data` array, in chronological order by default, with a `next_page` cursor if more results remain.